**Nobody on my team remembers if we got Legacy ZDR. Quick way to check?**

*I need it as a prerequisite for separating eligible and non-eligible customer traffic by workspace.*

Look at a new workspace on the Data retention page of the Claude Console, at platform.claude.com/data-controls/retention. That workspace's setting tells you whether your organization has Legacy zero data retention (ZDR). In an organization without Legacy ZDR, workspaces have standard data retention, so that's what you'd see there. Accepting the Platform Zero Data Retention terms doesn't change this by itself. If the check shows you don't have Legacy ZDR, ask your Anthropic account team about getting it before you separate traffic.